An engineer auditing a web app's dependencies was reading through the anthropics/anthropic-sdk-typescript repository on GitHub and came across a folder of code for handling URL query strings. She wanted to know where that code came from, and whether her team could import it directly instead of adding another library.

The folder is `src/internal/qs`. It holds a vendored version of neoqs (PuruVJ/neoqs), meaning a copy kept inside the repository itself. Neoqs is a TypeScript rewrite of qs (ljharb/qs), a query string library, so the lineage runs from qs to neoqs to the SDK's copy.

Importing it would be a poor fit for her app. The `src/internal` directory's README says its modules "are not part of this package's public API and will change between releases," and that applies to `src/internal/qs` too. Code depending on it could stop working after an SDK upgrade.